**A chess engine's verdict comes in several moves later**

Players in a chess-coaching app keep discussing a game while a deep engine analysis runs in the background. The developer relies on prompt caching for the long coaching prompt and on preserved thinking for Claude's earlier reasoning, and fears the delayed verdict will break both.

Async tools on the Claude Messages API handle this well because of where the results land. A running result (the analysis is still going) and a late result (one delivered in a later message) are new content at the end of the conversation, so they pass preserved thinking's prefix check.

The cache benefits from the same placement. A late result goes at the end of `messages`, so it usually changes nothing that is already cached. "Usually" has exceptions: a late result can invalidate cached content after an empty or left-out response, or right after a response that ends at a `compaction` block.